**Write steps for Claude Code in CI/CD**

Write steps are pipeline jobs in which Claude Code changes the repository: fixing lint, updating generated docs, or addressing review comments through `@claude` mentions. They are added after read-only steps and sit behind the gates the team already has. Branch protection ensures that whatever the agent produces shows up as a pull request, and the agent is given no way to push to main.